**Q: Who is Prosper Global, and how big was its Claude trial?**

Prosper Global is a global humanitarian organization that runs more than 200 programs across 35+ countries. Anthropic published a "Claude for Nonprofits" Q&A with the organization about its pilot of Claude, which involved 13 teams. In that pilot, 98% of users reported faster workflows with Claude, a figure that reflects what pilot users said about their own work. The interviewee was Nayid Orozco, Prosper Global's AI Solutions and Delivery Manager. Besides the 13-team pilot, the conversation covered what changes when field teams hold the tools themselves and where AI fits in the future of humanitarian work.